Before each release, a public library's catalog team runs a pipeline step that checks every stored login its agents depend on. A new shelving agent reaches an inventory MCP server as itself, with no stored secret, and the team wants to add it to the same check.

The existing check won't cover it. The shelving agent uses a `wag` credential, a workload authorization grant in Claude Managed Agents (beta, available by request), and the Managed Agents validation endpoint for OAuth credentials doesn't support that credential type. Creating the credential proves nothing either, since creation doesn't contact the server.

The pipeline step should start a session that references the vault, send a message that requires one of the inventory server's tools, confirm the call if approval is required, and look for an `agent.mcp_tool_result` event containing the tool's output.